The founder of a small candle brand knows he should post regularly, but pouring and packing orders fill his days, and his accounts go quiet for weeks.

The marketing workflow in Claude for small business, Anthropic's offering of ready-to-run workflows for owners, can take over the preparation. Claude can build a two-week posting calendar that uses product shots from his store and comes complete with written captions. All of it is submitted for his approval, so his part is reviewing the calendar, pictures and captions instead of producing them from nothing. This fits the wider marketing role that Anthropic describes for Claude, in which campaigns get planned, made and measured. He turns the workflow on by installing the Small Business plugin and picking it among the jobs that Claude handles.